**We're on Claude Enterprise and our key has the write scope. Does that guarantee we can add and rotate Claude Tag credentials by API? Our organization stores its data outside the US, if that matters.**

It matters. Being a Claude Enterprise organization is required for the Claude Tag API beta, and `write:claude_tag` is required for changes, but those two aren't always enough. Some organizations have restricted changes and can't add or update Bundle credentials, the stored secrets Claude uses to call outside services from Slack. Organizations that store data outside the US are among them. Rotation is an update, so a secret-rotation pipeline built on this API won't work for yours.